Every morning someone at an energy-report summarizer asks in chat whether Anthropic has cleared the new utility client yet, and nobody knows where to look. The company serves Claude on Amazon Bedrock, with services written in Python, Go and C#.

The answer is on the client's user profile, the record that identifies an end customer to Anthropic for Enterprise Frontier Safeguards (EFS). Anthropic has approved the profile when `programs.efs.status` is `active`. In Python, retrieving the profile shows it:

```python
import anthropic

client = anthropic.Anthropic()

profile_id = "uprof_011CZkZCu8hGbp5mYRQgUmz9"
profile = client.user_profiles.retrieve(profile_id)

print(profile.programs)
```

The Go and C# services read the same value under a capitalized name, `Programs.Efs.Status`. Until it reads `active`, the team holds off on the remaining onboarding work, such as creating the client's Bedrock project.